**Q: What kinds of failure should a plugin that calls MCP tools be ready for?**

The plugin-dev mcp-integration skill for Claude Code sorts MCP (Model Context Protocol) errors into three kinds, each with its own advice.

Connection failures happen when the server is unavailable. Provide fallback behavior in commands, inform the user of the connection issue, and check the server URL and configuration.

Tool call errors are failed MCP operations. Validate inputs before calling the tools, give clear error messages, and check rate limiting and quotas.

Configuration errors are caught by validating the setup. Test server connectivity during development, validate the JSON syntax, and check the required environment variables.